**PDF support: charts, diagrams and other non-text elements**

PDF support gives Claude an image of each page, which opens a document's visual elements to questions. A developer can request insights on charts, diagrams and other non-textual content, and the response can draw on what is written as well as what is pictured. This holds for all active models, such as `claude-opus-5-6`. The feature relies on Claude's vision capabilities, so it shares the limitations and considerations of other vision tasks.